Upgrading the Anthropic C# SDK across a major version boundary is the step that moves a .NET application to a newer Claude API version. The SDK uses the API version that was current when its major version was released, so the API version advances together with the major number of the `Anthropic` NuGet package. To adopt `2026-10-21`, for instance, the application upgrades to 13.0.0, the first release that uses it. Anthropic's guide "Migrating to API version 2026-10-21" explains how to carry out that upgrade.